**Q: Our managed `PostToolUse` hook rewrites tool results, and Claude now gets an error about the rewrite. What did we do wrong?**

The likely cause is the shape of what the hook returns. Claude Code 2.1.334, dated December 1, 2026, changed managed `PostToolUse` hooks so that when a tool can't use a hook's rewrite, Claude gets an error that says so. To keep the rewrite, the hook has to return the tool's own output shape. Compare what your hook returns with the output of the tool it runs for, and make the two match in structure. If one managed hook handles several tools, it should return each tool's own shape for that tool's results.